**I need to find out which claude.ai project is driving our bill. Last I checked, the analytics couldn't go down to that level.**

That changed on December 10, 2026. The Usage and Cost Analytics API added the ability to break down usage and cost by claude.ai project, and also by project tag. A project tag is a label that classifies a Claude Enterprise organization's usage and cost, so you can look at single projects or at groups of projects that share a tag.

Eligibility is limited: the breakdowns launched in beta for Claude Enterprise organizations with access to project tags. If your projects aren't tagged yet, the Admin API for project tags, released in beta the same day, can set tags on claude.ai projects from your own systems.